The maintainer of a log-analysis assistant wrote a list of regular expressions to sort harmless shell commands from dangerous ones. The list keeps growing, and it knows nothing about what the operator asked for or what the agent did a minute ago.

The `auto` permission policy in Claude Managed Agents (beta) moves this judgment to the server. With `permission_policy` set to `{"type": "auto"}`, the server evaluates every call before it runs. It weighs context such as which tool is being called, the input to that call, the calls the agent made earlier, and your intent, which means what you have asked for.

Because the decision depends on context, the tool name alone doesn't fix the result. Two `bash` calls can be treated differently by the server. On Anthropic-hosted Claude Managed Agents, these checks aren't billed.